**Letting an unused Enterprise key lapse**

*Asked:* We handed a Claude Enterprise admin key to an invite-automation tool months ago and now want that key out of service. I assumed these things time out eventually, so can we simply wait?

*Answered:* Waiting won't retire it, because an Enterprise Admin API key, the scoped key that programs use to manage a Claude Enterprise organization, doesn't expire. You take it out of service by replacing it. Create a new key in claude.ai, switch the tool to the new key, and check that its calls succeed. Then delete the old key on the API settings page, https://claude.ai/admin-settings/api-access, found under **Organization settings** > **API**. You may be thinking of the token with the `org:admin` scope, which is short-lived; that credential is for Claude Console organizations.